**Q: Creating a Claude dream on Google Cloud (Anthropic managed): where does the workspace ID go, and how do I authenticate?**

The workspace ID goes in the URL path, after the project and `locations/global`. Authentication uses a bearer token printed by `gcloud`. A dream is a beta asynchronous job that reorganizes a memory store using past sessions, and this request starts one:

```bash
curl https://claude.googleapis.com/v1/projects/$ANTHROPIC_GOOGLE_CLOUD_PROJECT/locations/global/workspaces/$ANTHROPIC_GOOGLE_CLOUD_WORKSPACE_ID/invoke/v1/dreams \
    -H 'Content-Type: application/json' \
    -H 'anthropic-version: 2026-10-21' \
    -H 'anthropic-beta: dreaming-2026-04-21' \
    -H "Authorization: Bearer $(gcloud auth application-default print-access-token)" \
    -d '{
          "inputs": [
            {"type": "memory_store", "memory_store_id": "memstore_..."},
            {"type": "sessions", "session_ids": ["sesn_..."]}
          ],
          "model": "MODEL_ID"
        }'
```

Keep the `anthropic-beta: dreaming-2026-04-21` header, which the beta endpoint requires. Swap in your own memory store and session IDs, plus a model that the Dreams guide lists as supported.